**Which Anthropic products did Workato's CTO credit with changing daily work there?**

He named Claude Sonnet and Claude Code. In Anthropic's case study on Workato, the agentic orchestration company, Chief Technology Officer Adam Seligman said: "Claude Sonnet and Claude Code have really changed the way every employee works, from more seamlessly engaging customers to how we deliver new products." His remark spans customer-facing work and product delivery, and he applies it to the whole workforce. It appears in the case study's account of Workato's internal results, after the company connected Claude to its own business systems through MCP servers.